**Only we can end a link, right?**

*Our runbook says a Claude Platform OAuth connection lasts until our team removes it. A colleague disagrees. Who's right?*

Your colleague is. In linked billing (a beta feature), a connection, the record that ties a customer's Claude organization to their user profile in your organization, can be ended by either party.

On the customer's side, a member of their organization with the Admin or Billing role can unlink your app, which is recorded as `revoked_by_admin`. On your side, your organization or your back end can unlink the customer, which is recorded as `revoked_by_app_owner`. The value appears in `last_revoked_reason.type` when you call `GET /v1/user_profiles/{id}` for a `disconnected` profile. Other reason values may appear, as these two are examples.